A network engineer named Dalia runs Claude Code from a scheduler, with no terminal attached. Some job definitions set the proxy as a bare address like `proxy.internal:8080`, and she wants those jobs to halt immediately so that someone fixes the value.

Setting `CLAUDE_CODE_DISABLE_PROXY_SCHEME_REPAIR` to `1` gives her that behavior. Claude Code then stops at startup when `HTTPS_PROXY` or `https_proxy` holds a plain `host:port`, and it does so even when it starts with no terminal.

```bash
export HTTPS_PROXY="proxy.internal:8080"
export CLAUDE_CODE_DISABLE_PROXY_SCHEME_REPAIR=1
claude
```

With these lines, the run ends at startup because of the plain proxy address. Two conditions apply. Claude Code ignores the variable in project and local settings, so committing it to a repository's settings has no effect; Dalia puts it in the scheduler's environment. It also needs Claude Code v2.1.327 or later.